**Where `patch_artifacts.py` is willing to write**

`patch_artifacts.py`, the script that renders patch products for the Claude Security plugin for Claude Code, accepts only one kind of destination: a `patches/` directory inside a `CLAUDE-SECURITY-<timestamp>` report folder. It refuses to write anywhere else. The stated reason is that a mistaken path should never get an arbitrary directory fenced with a `.gitignore`.

```
CLAUDE-SECURITY-<timestamp>/patches/
```